**Q: I've installed Zoom's Rivet library. How do I set up the client, and what credentials does it want?**

In the TypeScript example from the partner-built Zoom plugin's OpenAPI reference (anthropics/knowledge-work-plugins), Zoom Rivet, Zoom's official API client library, is imported as a default export and constructed with three values: an account ID, a client ID and a client secret. The example reads all three from environment variables.

```typescript
import Zoom from '@zoom/rivet';

const zoom = new Zoom({
  accountId: process.env.ZOOM_ACCOUNT_ID,
  clientId: process.env.ZOOM_CLIENT_ID,
  clientSecret: process.env.ZOOM_CLIENT_SECRET,
});
```

So `accountId` comes from ZOOM_ACCOUNT_ID, `clientId` from ZOOM_CLIENT_ID and `clientSecret` from ZOOM_CLIENT_SECRET. The resulting `zoom` object is what the example then uses for its API calls.